**What output format should I ask Claude for when it re-ranks search results?**

Ask for JSON with a single list of ids. The re-ranking prompt in the Claude Academy course on Claude with Google Cloud's Vertex AI ends with "Respond in the following format:" followed by this shape:

```json
{
"document_ids": str[] # List document ids, {k} elements long, sorted in order of decreasing relevance
}
```

`document_ids` is a list of strings, each being the id of one candidate document from the prompt. The list is k elements long, where k is the number of documents you asked Claude to select, and the most relevant document's id comes first. Your code parses this JSON to get the new order.